`client.Beta.Messages.New` and `client.Messages.New` are the two routes to structured outputs, Claude replies in JSON that follows your schema, in the Claude Go SDK. The first accepts a Go struct as the schema, a capability that is in beta. The second is the stable method, and with it you supply a raw JSON schema instead of a struct.